**The `data` array in a List Memory Stores response**

`data` is the response field that holds the results of List Memory Stores (`GET /v1/memory_stores`), a beta endpoint of the Claude API. It is an array of `BetaManagedAgentsMemoryStore` objects, one for each memory store on the current page, sorted with the newest first. If no store matches the filters in the request, such as the `created_at[gte]` and `created_at[lte]` creation-time bounds, the array is empty.